Bringing earlier work into Claude is a selective copy: the user decides which chats, projects, and artifacts to take, and the originals stay in place. The option may depend on an admin turning it on. Anthropic described this arrangement on December 2, 2026 for users of the standalone Claude Science app, as access to the beta moved into Claude.